Apollo, a sales engagement platform whose AI messaging runs on Claude, drew reports of time savings from its customers in Anthropic's customer story. Dan Vovan at FLO EV Charging said, "Apollo's email creation tool cut my writing time by 80%." Conner Eagleton at Qualytics said, "Apollo's AI prospecting tools cut my prospecting time by almost 40%." Both figures are the customers' own accounts of their work.